**Four wrong assumptions about switching off Anthropic Human Review on Claude Platform**

Anthropic Human Review is the step in which a small team at Anthropic can look at what automated safety monitoring has found in an organization's prompts and responses. Turning it off removes that step, but people often expect it to remove more than it does.

*Assumption 1: "Monitoring ends too."* It doesn't. Automated safety monitoring covers every workspace that uses Anthropic-managed storage or Enterprise Frontier Safeguards (EFS), whatever the review setting is. The workspaces that these systems leave out are the ones on Legacy Zero Data Retention (ZDR).

*Assumption 2: "With our own bucket, Anthropic's systems never touch the data."* Customer-owned storage, which EFS allows, is still accessed by Anthropic's systems. They write your Sealed Safety Data into the bucket, then read it back in order to run automated safety monitoring. When the bucket is in Amazon S3, AWS CloudTrail is the reference point for Anthropic's calls.

*Assumption 3: "Anthropic stores nothing once review is off."* Two kinds of data remain stored by Anthropic. Batches sent through the Batch API are stored under either setting, and EFS workspaces are no exception. The data of every Claude Managed Agents session is stored as well, including its prompts and responses, and it falls outside what EFS covers.

*Assumption 4: "Every access leaves an `anthropic_access` event."* Access Transparency records that event when a person on Anthropic's review team views your data, and only where Access Transparency covers the access. An automated check produces no such event. Some data in an organization lies outside Access Transparency's coverage altogether.